**`workflowName`, `summary` and `transcriptDir` in `WorkflowOutput`**

Three optional string fields of `WorkflowOutput`, the `Workflow` tool's result type in the TypeScript Agent SDK, describe the run that was launched. `workflowName` repeats the `meta.name` value from the workflow script. `summary` is a one-line description of what the workflow does. `transcriptDir` is the directory where subagent transcripts are written while the workflow executes.

```typescript
// Excerpt of WorkflowOutput
workflowName?: string;
summary?: string;
transcriptDir?: string;
```